A request for one version of a Plugin in a Claude Enterprise organization works without any beta header, provided that it carries `anthropic-version`, for example `anthropic-version: 2026-10-21`. Sending the beta header is also allowed, since the Plugins API's Get Plugin Version endpoint treats it as optional. The header in question is `anthropic-beta`, and the value that the endpoint accepts is `ce-plugins-2026-09-01`.